A front-end designer was describing a layout bug to Claude Code in long paragraphs because the evidence was a screenshot. She also pasted stylesheet contents by hand, and she wanted to try a colleague's tool server for a single session.

Claude Code 0.2.75, released on April 21, 2025, covered all three needs. Image files could be dragged in or copied and pasted directly into the prompt, so the screenshot replaced the paragraphs. Typing `@` with a file name (an @-mention) added that file directly to context, which ended the manual pasting.

For the trial, the release allowed one-off MCP servers to be run by passing a configuration file at startup:

```bash
claude --mcp-config <path-to-file>
```

She substituted the path of the file her colleague had sent.